**Q: Am I right that `/wrap-up` in the launch-your-agent repo is its own skill, and that the main skill calls it at the end?**

Yes on both counts. In Anthropic's anthropics/launch-your-agent repository, `/wrap-up` is a companion Claude Code skill in `.claude/skills/wrap-up/`. It owns the close-out and status check for an agent built on Claude Managed Agents: refreshing the overview page, recapping the primitives, the run log, tailored extensions and a hygiene sweep.

The wrap-up skill reuses the main skill's reference files through the path `../launch-your-agent/references/`. Phase 4 of launch-your-agent first finalizes NEXT-DIRECTIONS, the plan of later versions, and then invokes `/wrap-up`. The README adds that you can also run `/wrap-up` yourself when you finish or at any later time.